A user who reworks the fictional Tamberwick Home support desk does not have to arrive at the same design as the reference. The answer key in anthropics/single-agent-loop-kit allows a different outcome to count as correct, on the condition that the eval still holds. For comparison, the example ships a single possible end state consistent with that key, found in the `single_loop/` directory.